Code that parses a dream listing from the Claude API needs to read two things: the dreams themselves and a pointer to more results. The dreams, sorted from newest to oldest and typed as `BetaDream`, sit in the array `data`. The pointer, a cursor string or `null`, sits in `next_page`. Together these form the response object of the beta List Dreams endpoint, `GET /v1/dreams`.